**What's the last column of the latency options table for? Free-form comments?**

It has two defined jobs. A measured latency search compares many changes to a Claude API workload on an eval, and its options table has one row per lever (a candidate speed-up) under this header:

```
Option | What it moves | Status | Result: seconds, quality, cost | Note
```

Note first records which route measured the lever, so the reader knows where the numbers in that row came from. Second, when the lever is a trade, Note says what the trade gives up. The figures themselves belong in Result, which holds the ratio to the same pass's baseline with its interval, followed by quality and cost per task.